The `tres-onboarding` skill in the TRES Finance plugin for Claude Code gives Claude a review duty at Step 5, Cost Basis. That step invokes `tres-cost-basis` to trigger the cost basis calculation, and the onboarding instructions then say: "Review any financial issues (negative balances, missing fiat prices) that surface." Negative balances and missing fiat prices are the two kinds of issue it names for this step.